**We hand out the `developer` role fairly freely. Any reason to tighten that before going to self-hosted Claude Managed Agents 0.20.0?**

Yes, if you have a service that trusts session metadata in headers or in agent tokens. In 0.20.0, someone with the `developer` role can set that metadata to pose as someone else, so such a service could take one person for another.

In that setup, keep the `developer` role only for people that you trust. Review who holds it before the maintenance window and narrow the list where needed. This item depends on your setup, so first find out whether any of your services relies on session metadata from headers or agent tokens.